# Lecture notes: the reach of the SDK's checks in a browser agent

The browser toolset, in beta in the Anthropic Python and TypeScript SDKs, sits between Claude and a driver, the code that operates the browser. It can check a call before passing it on, but it doesn't watch the browser's traffic.

**What the SDK enforces.** Three of the six safety steps run in the SDK, using what you pass in: the URL policy (your function that approves or refuses `navigate` URLs), the confinement of uploads and downloads (or uploads left off), and the `confirm` callable that gates consequential members.

**What it leaves to you.** The driver must intercept requests and check them with the policy's rules. The deployment must set egress policy on the container and give each session's browser host its own container or VM.

**Where the URL policy stops.** It runs for `navigate` and no other member. Within `navigate`, the values `"back"`, `"forward"`, and `"reload"` skip it. Links, form submissions, redirects, and a page's own requests are seen only by the driver, which explains why interception belongs there. Egress rules cover what no URL check can see.

**An empty setting.** Passing `url_policy=None` in Python or `urlPolicy: null` in TypeScript makes the SDK refuse every `navigate` to a URL, so an empty value read from configuration can't disable checking by accident. TypeScript's `undefined` offers no such protection: it equals omitting the option, and no URL is checked.

**Ownership.** The SDK calls the policy, but you write it and must make it production ready. That includes assuming that an attacker can choose any hostname or URL found in page content.